An IT administrator named Tomasz has been asked to clear out a test prototype left over from a finished project. It went through many revisions, and he has two questions: must he remove each revision separately, and can he get the prototype back if a colleague wants it later?

The prototype is a Code Artifact, and the Claude Compliance API's Apps endpoints include "Delete Code Artifact" for removing one:

```
DELETE /v1/compliance/apps/code/artifacts/{artifact_id}
```

One request is enough, since it permanently deletes the Code Artifact and all its versions. The answer to his second question is no: this is a destructive operation that cannot be undone.

Tomasz therefore confirms the `artifact_id` before sending the request. If anyone wants a copy, he first calls `GET /v1/compliance/apps/code/artifacts/{artifact_id}/content`, which streams the Artifact's current content.